Image, video and carousel ads for Pinterest can be built from within Claude, together with campaigns and ad groups, and no change goes through until the user has approved it. That is the description given in the Claude marketplace listing for a plugin that relies on Markifact's Pinterest Ads MCP to do the building. The plugin's name is Pinterest Ads by Markifact.